No permission request appears when an iPhone or iPad widget made by Claude receives an app's content through a chat or a scheduled task. Most apps the user has connected to Claude are available to such a task, even those added afterward. To end the flow of new content, delete the task. Removing content by deleting the widget clears it from the widget only, so other places, such as the chat that produced the widget, may keep copies. These rules cover custom widgets in Claude for iOS, a beta feature for Pro, Max, and Ultra plans.